Marcus leads a small team that builds an internal inventory app in Ruby. His habit is to record every development tool in the project's Gemfile, the file listing its gems, and he would like to handle Ruby support for Claude Code the same way.

Anthropic's ruby-lsp plugin, a Ruby language server for Claude Code in the claude-plugins-official repository, documents a route for this. Its README recommends a direct `gem install ruby-lsp`, but it also describes installation via Bundler in two steps. First, Marcus adds this line to the Gemfile, which places the gem in the development group:

```ruby
gem 'ruby-lsp', group: :development
```

Then he runs:

```bash
bundle install
```

The plugin's requirement of Ruby 3.0 or later still applies, so his project has to meet it.